**Where does the beta flag for Claude progress updates go on bedrock-runtime, and which models take it?**

Put it in the request body. On Amazon Bedrock (bedrock-runtime), the beta name goes in the `anthropic_beta` array, alongside the display setting. These are the relevant JSON fields:

```json
{
  "anthropic_beta": ["thinking-display-updates-2026-08-18"],
  "thinking": {"type": "adaptive", "display": "updates"}
}
```

Progress updates are the short notes Claude writes between tool calls, and they're in beta on the Messages API there. The supported models on bedrock-runtime are Claude Fable 5.2, Claude Mythos 5.2, Claude Fable 5.1, Claude Mythos 5.1, Claude Fable 5, Claude Opus 5.6, Claude Opus 5.5, Claude Sonnet 5.6 and Claude Sonnet 5.5. Amazon Bedrock, as distinct from bedrock-runtime, supports fewer models.